Two developers at the same agency both have `CLAUDE_CODE_SUBPROCESS_ENV_SCRUB=1` set to keep credentials away from the commands Claude Code runs. On Oleg's machine a test command can still print `NPM_TOKEN`; on Mei's it prints nothing. Oleg hasn't upgraded in months.

The version explains it. Before Claude Code v2.1.251, the subprocess environment scrub removed `ANTHROPIC_API_KEY` and `AWS_SECRET_ACCESS_KEY` but did not change `NPM_TOKEN`, `DB_PASSWORD` or `CLAUDE_CONFIG_DIR`. It also left a password-bearing `DATABASE_URL`, `PIP_INDEX_URL` or `NPM_CONFIG_REGISTRY` as it was.

Oleg needs v2.1.251 or later to get Mei's behavior. There the scrub removes `NPM_TOKEN`, `DB_PASSWORD`, `CLAUDE_CONFIG_DIR` and such a `DATABASE_URL`, and it cuts the username and password out of the two registry URLs.